The Anthropic Python and TypeScript SDKs fail before sending a request when no credential is configured. Since nothing reaches the Claude API, the API never returns a 401 `authentication_error`, and there is no 401 to catch. Setting `ANTHROPIC_API_KEY`, or running `ant auth login` and leaving the client constructor empty, supplies a credential.